# Checklist: auditing models before enabling async tools

Use this list before requesting async tools for a session in Claude Managed Agents (beta, header `managed-agents-2026-04-01`). It follows the checks that the API makes at session creation.

1. **Work out the agent's effective model.** The API tests the agent's model after any configuration overrides are applied. If an override swaps the model, the swapped-in model is the one that needs async tool support.
2. **List every predefined agent that the agent references.** Each one's model is tested. Include agents kept for rare branches, because a listed agent counts even if the session never starts it.
3. **Skip the advisor.** The advisor's model is not part of the support check.
4. **Attempt the creation and read the message of any failure.** `does not support async tools` names the model to replace. `is not available for this session` points to availability: Anthropic doesn't offer async tools to you or for this configuration, or has stopped offering them, so contact support. For either message, omitting `async_tools` (`asyncTools` in Java and PHP, `AsyncTools` in C# and Go) is also a fix.
5. **Prepare for a refusal after launch.** While the session runs, the Messages API can refuse async tools for a thread's model or for your organization, which appears on the stream as `model_request_failed_error`. Interrupt the agent first so that its open scripts end. Then create a new session, either without async tools or, when the model caused the refusal, with a supported model.